The Hardware Buddy BLE bridge in the Claude desktop app for macOS and Windows reconnects to a paired Bluetooth LE device automatically, and it does so in the background. As a result, the Hardware Buddy window does not have to stay open during ordinary use. It is needed for three things only: the initial pairing, the stats panel, and the folder drop target, where a dropped folder is streamed to the device.